Leaving `scheduler.max_concurrent_turns` unchanged means that a single self-hosted Claude Managed Agents server can have up to 256 things running at the same time. Half of that total is 128 workflow agents, the agents started by scripts from dynamic workflows (beta). The other half is the server's 128 other turns. If runs often approach the 128 workflow agents, give each server 4 vCPUs and 8 GiB of memory, with 1 GiB extra when the Files API is used.